# Order of Operations for a Zoom Video SDK for Linux Application

The partner-built Zoom plugin in anthropics/knowledge-work-plugins maps the Zoom Video SDK for Linux as levels reached one from another. Read as a sequence, an application moves through these stages.

**Stage 1: create and initialize (Level 1).** `CreateZoomVideoSDKObj()` produces the SDK singleton, and `initialize(init_params)` prepares it.

**Stage 2: fill in the session context before the join.** Any virtual device for injecting custom media must be assigned now, ahead of `joinSession`. Custom microphone audio goes in `session_context.virtualAudioMic`, custom video in `session_context.externalVideoSource`, and a virtual speaker for headless use in `session_context.virtualAudioSpeaker`.

**Stage 3: join (still Level 1).** The call is `joinSession(session_context)`.

**Stage 4: get the session (Level 2A).** `getSessionInfo()` returns the session object.

**Stage 5: list participants (Level 3).** `getRemoteUsers()` returns the remote users.

**Stage 6: subscribe to a pipe (Level 4).** A pipe delivers one user's raw data. The plugin's complete navigation example takes the first remote user's video pipe and subscribes at 720P:

```cpp
IZoomVideoSDKUser* remoteUser = remote->GetItem(0);
IZoomVideoSDKRawDataPipe* videoPipe = remoteUser->GetVideoPipe();
videoPipe->subscribe(ZoomVideoSDKResolution_720P, videoDelegate);
```

Here `remote` is the vector from stage 5, and `videoDelegate` is the object whose callbacks receive the frames.

**Stage 7: start features through helpers (Level 2B).** Helpers are objects on the SDK singleton that control individual features. Recording to the cloud uses `getRecordingHelper()->startCloudRecording()`, live streaming uses `getLiveStreamHelper()->startLiveStream()`, and transcription uses `getLiveTranscriptionHelper()->startLiveTranscription()`.